Making complex, multi-hour workflows a routine part of software development was the expectation behind one company's shift in how it used an AI coding tool. The starting point had been quick tasks, and the scope was being extended to longer work. An earlier test had already produced seven hours of autonomous coding in a single run on vLLM, an open-source library. Anthropic's customer case study attributes this ongoing expansion to Rakuten and its use of Claude Code.